A data file that the code execution tool saved before a pause survives only if the follow-up request runs in the same container. When the Claude Messages API returns `pause_turn`, its server-side loop stopped at the iteration limit, and a continuation that names no container is given a fresh one without the turn's earlier files. To avoid the loss in Python, check whether the paused response has a `container`, store `response.container.id`, and send it through the `container` parameter.

```python
messages.append({"role": "assistant", "content": response.content})
if response.container:
    container_id = response.container.id

response = client.messages.create(
    model="claude-opus-5-6",
    max_tokens=4096,
    messages=messages,
    tools=[{"type": "code_execution_20250825", "name": "code_execution"}],
    container=container_id,
)
```